**The reach of `subagents.predefined_agents`**

`subagents.predefined_agents`, in the `multiagent` block of Claude Managed Agents (beta), lists the previously created agents that the session's agent can delegate to. An entry there has no effect on `workflows.predefined_agents`, which is a separate list naming the agents that a workflow can use. Neither list holds anything by default, and entries in both follow the same rules. These settings belong to the `multiagent_20261001` type, which Amazon Bedrock does not support.